**We're pinned to a Claude Code release older than v2.1.181 and route through an LLM gateway that caches on the request body. Anything we should configure?**

Set `CLAUDE_CODE_ATTRIBUTION_HEADER=0`. Claude Code places an attribution block, holding the client version and a prompt fingerprint, at the start of the system prompt. Before v2.1.181, that block also included a per-request token on custom base URLs and Microsoft Foundry connections. A value of `0` omits the block.

On those older versions, use `0` in three situations:

- Your LLM gateway caches on the request body, which is your case.
- Your LLM gateway forwards requests to a third-party provider.
- You connect to Microsoft Foundry directly.

```bash
export CLAUDE_CODE_ATTRIBUTION_HEADER=0
claude
```